**Who attaches the secret? Comparing credential routes in Claude Managed Agents**

Consider a release agent that updates tickets through an MCP server, pushes to an attached GitHub repository, and calls an internal deployment API. In Claude Managed Agents none of these secrets needs to enter the sandbox, where the agent's code runs, but different parties add them.

| Outbound action | Who adds the credential | Where it comes from |
|---|---|---|
| MCP tool call | An Anthropic-side proxy | The vault |
| `git pull`, `git push`, GitHub REST calls on an attached repository | A git proxy | `authorization_token` on the `github_repository` resource |
| Custom tool | Your orchestrator | Wherever your application already keeps it |

In the first two rows, injection happens after the request has left the sandbox. The MCP row needs preparation in the Claude SDK: `client.beta.vaults.create(...)` makes a vault, Anthropic's managed credential store, and `client.beta.vaults.credentials.create(...)` fills it. Whether you make one vault per tenant or user, or share a single vault, follows from your own model.

The third row is for cases that vault credentials do not cover. One such case is an API key on a self-hosted sandbox: the `environment_variable` credential type is not yet supported there. If the release agent runs self-hosted, the deployment API therefore becomes a custom tool, which is a tool your application executes on the agent's behalf:

1. The agent emits `agent.custom_tool_use`.
2. If the call is allowed, your orchestrator performs the authenticated request itself.
3. The orchestrator sends `user.custom_tool_result` on the authenticated event stream that delivered the call.

You expose no public endpoint for this exchange, and the deployment key stays outside the sandbox throughout.